The maintainer of an open-source changelog writer wants durations for its Claude API calls, and a contributor has submitted a patch that wraps every request in the production module with an always-on timer. The project already has an eval, a set of test tasks that checks answer quality, along with a runner script that executes them.

Timing code belongs in that runner. There it clocks the same tasks whose quality is being checked, which matters because a change counts as a win only when the eval shows quality held and a measurement shows the wait fell. Where an application has no logging of its own, the timing code goes behind a flag. So the contributor's patch should move into the eval's runner, or, if the tool logs nothing today, be switched on only by a flag.